A `wait` call is answered together with the result it was waiting for. Under async tools on the Claude Messages API, Claude calls `wait` while a slow tool is still running. Once that tool finishes, the application's next request adds two `tool_result` blocks to `messages`: one for the `wait` call (`toolu_02` below) and a second result for the original call (`toolu_01`) that holds the outcome.

```json
{ "role": "user", "content": [
  { "type": "tool_result", "tool_use_id": "toolu_02", "content": "A result arrived." },
  { "type": "tool_result", "tool_use_id": "toolu_01", "content": "227 passed, 1 failed: test_login" }
] }
```